Resource requests are guaranteed resources and limits are the maximum allowed, and the example Kubernetes Operations skill in plugin-dev's enterprise-devops sample plugin (anthropics/claude-plugins-official) says to always set both for production workloads:

```yaml
resources:
  requests:
    memory: "256Mi"
    cpu: "250m"
  limits:
    memory: "512Mi"
    cpu: "500m"
```

For tuning, the skill advises setting low limits at first, tracking actual consumption, increasing gradually based on metrics, matching requests to typical usage and setting limits at 2x requests for headroom.